The code execution tool is mandatory in every Claude API request that uses Skills, the beta feature that gives Claude packaged instructions, scripts and resources for tasks such as building Excel or PDF files. The Claude Cookbook Skills tutorial of October 14, 2025 warns that the tool MUST be included. In the Anthropic Python SDK it is an entry in the `tools` list passed to `client.beta.messages.create()`, with the type `code_execution_20250825` and the name `code_execution`:

```python
tools=[{"type": "code_execution_20250825", "name": "code_execution"}]
```